**Q: I have to explain to my product manager tomorrow what happens between a user typing "book a meeting" and our app confirming it. Can you lay out who does what in Claude API tool use?**

There are four steps, and the work alternates between your application and Claude.

1. Your application sends a request containing the user message and a `tools` array, which holds the definitions of the tools on offer.
2. When Claude determines that a call is needed, it responds with a `tool_use` content block giving the tool's name, a unique `id` and the structured `input`.
3. Your own code runs the tool, for example by calling your calendar API.
4. A second request carries the output back in a `tool_result` block.

In Anthropic's calendar example, `claude-opus-5-6` answers that second request with a plain-language confirmation for the user.